**Q: I'm happy for my colleagues to build plugins for our Claude organization, but I'd like somebody to look each one over before it lands in front of everybody else. Can I get that?**

Yes. On a Team or Enterprise plan, go to **Policy** in **Organization settings** and set **Publishing** to **Requires review**. With that value, a member who wants to publish a plugin to the organization submits it for review, and no other member receives anything from that request until a reviewer approves it. The value applies to skills as well as plugins. Reviewers are Owners and Primary Owners, plus, on Enterprise, members whose custom role includes managing the organization's libraries. They find the waiting submissions under **Requests** in **Organization settings**.